To limit access to a pilot group from day one instead of the whole organization, an Enterprise plan admin works through roles. The admin creates or edits a role carrying the Claude Science permission, gives that role to the pilot group, and only then enables the capability. A Team plan admin takes another route and switches the product on under admin settings → capabilities. Both procedures come from Anthropic's Claude Science adoption roadmap.